Sending only the beta header `thinking-binding-controls-2026-08-01`, without `thinking.block_binding.prefix_mismatch_behavior`, lets you see history edits without changing what the model receives. On Claude Fable 5.1, for instance, a Messages API request whose system prompt was re-rendered can return normally while listing each thinking block after the edit as having failed the preserved-thinking prefix check. All of these entries give `prefix_binding_mismatch` as their reason. Once a request sets the behavior field, they no longer occur. In `input_transformations` their type is `thinking_mismatch_allowed`.